**Absolute or relative file paths in a dynamic workflow prompt?**

The Claude Cookbook example for Claude Code dynamic workflows uses relative paths. It sets the working directory through `cwd=str(WORKSPACE)` in the Python Agent SDK's `ClaudeAgentOptions`, where `WORKSPACE` is the folder containing the files. The subagents that a workflow spawns work in the session's working directory. The prompt then ends by telling Claude how to name files:

```text
The working directory is already set to the folder containing these files. Refer to
every file by relative path (e.g. investor_update.md, sources/monthly_sales.csv) in
the script and in agent prompts; do not embed absolute paths.
```

That instruction covers two places: the JavaScript orchestration script that Claude writes, and the prompts that the script hands to each subagent.